**When the secret references checkbox is missing**

The **Use secret references from your self-hosted agent proxy** checkbox on the claude.ai custom connector form is what lets a credential point at an entry in the self-hosted Agent Proxy's secrets file. If the form doesn't show it, don't type `secret:<id>` into the value field. Text entered in that field is saved as the secret itself, not as a reference. Do two things instead: check that an Agent Proxy key exists, and ask someone with permission to manage your whole organization to save the credential.